**New to Claude Platform administration. I came across "organization webhooks" and can't tell what they report. Are they for member invites and API key changes?**

Their subject is different: organization webhooks carry events about enforcement actions on your organization's user profiles. You register a webhook endpoint, meaning a URL that receives events, and those enforcement events are delivered to it.

For invites and keys, query the Admin API instead. In the Anthropic Python SDK, `client.organization.invites.list(limit=10)` lists pending, accepted and expired invites, and `client.organization.api_keys.list(limit=10)` lists API keys with their status. Set up an organization webhook when you want your own system to hear about an enforcement action on one of your organization's user profiles.